Anthropic's 90-day pilot roadmap for life sciences, part of its Enterprise AI Transformation Guide for Life Sciences, advises recruiting a pilot's first users and champions during Days 1–30. The people to choose are respected scientists and regulatory specialists, and the group should include a few thoughtful skeptics. These recruits are given a direct line to the project team.